**Three first pilots compared**

Anthropic's enterprise AI transformation guide for life sciences recommends three projects as strong first pilots. They differ in the problem addressed, the work done, and the argument for starting there. All the claims below are the guide's.

| | Documentation and regulatory reports | Research synthesis and literature review | Clinical trial protocol analysis |
|---|---|---|---|
| Inputs | Research data, study protocols, clinical findings | PubMed, bioRxiv, proprietary databases | Full trial protocols |
| Outputs | Structured documentation, from regulatory submissions to research reports | Cited, structured insights tied to a specific research question | Flagged inconsistencies and structured summaries with cited protocol sections |
| Case for starting here | It does not alter scientific judgment | It is assistive and fully reviewable | A human validates every finding |

Scientific documentation and regulatory report generation is described as an ideal first investment. Scientific writing accelerates workflows that already exist, and the project can begin with a small team. When it is done well, the guide says, it reduces researcher burnout, returns time to actual science, and shows quick return on investment (ROI).

The literature project answers a problem of volume. Scientific knowledge doubles every few years, according to the guide, and keeping current across hundreds of papers by hand is impossible. Here the guide describes Claude synthesizing findings across large bodies of literature.

The protocol project answers a problem of time and staffing. Checking a protocol against regulatory guidance, eligibility criteria and endpoint definitions can take weeks and several specialist reviewers. In the guide's description, Claude ingests the whole protocol, cross-references it against guidance, and prepares its summaries for reviewers to validate.